Elena, who sets returns policy for an outdoor-gear shop, hears that engineers are building tests for the support agent. She asks who decides what counts as a correct handling of a damaged-item complaint.

Under the Baseline step of Anthropic's single-agent-loop-kit, Claude drafts and a person decides. For each eval task, Claude drafts what "done" means: what should have changed in the systems and what the user must have been told. It then shows the person a list, one line per task with what it grades, asks for corrections, ends its turn and waits.

The skill tells Claude not to settle an expected outcome on its own, because a wrong one scores every later change against the wrong answer. Once corrected and agreed, the set becomes the main metric and is recorded in `PLAN.md`.